Léa runs a translation agency's tooling and builds document locations from titles that translators paste in from word processors. The titles carry accented letters, the occasional invisible character, and sometimes a whole sentence. She wants to clean them before saving notes to a memory store on Amazon Bedrock.

The Claude API's beta Create a Memory endpoint on Amazon Bedrock sets character and length rules for `path`, the location of the new memory (a text document inside the store). A path can't contain control characters, format characters, or the line and paragraph separators U+2028 and U+2029. It must be in Unicode Normalization Form C and at most 1,024 bytes long, and the schema sets minLength 2 and maxLength 1024.

Léa's cleanup step strips the forbidden characters, normalizes the string to Form C and checks the length in bytes before sending the request.